Anthropic's case study on Parcha reports the outcomes of the company's adoption of the Claude Agent SDK. Compliance processes that previously required months of custom development deployed rapidly with institution-specific configurations, and Parcha could serve more types of customers in a more self-serve way. For the banks and fintechs that are Parcha's clients, the stated benefits were faster onboarding, stronger security and the ability to innovate without regulatory friction.